Before enabling a record button in his Windows tutoring app, Mateo wants to find out whether the signed-in teacher may save the current Zoom lesson to disk. The Windows Meeting SDK local recording example in the Zoom plugin (anthropics/knowledge-work-plugins) asks the `IMeetingRecordingController` two questions, in order, inside its `canStartRecording()` function.

```cpp
if (!g_recordController->IsSupportLocalRecording()) {
    std::cout << "Local recording not supported" << std::endl;
    return false;
}

// false = local recording, 0 = current user
SDKError err = g_recordController->CanStartRecording(false, 0);
```

`IsSupportLocalRecording()` comes first, and a negative answer ends the check. Only then does the code call `CanStartRecording(false, 0)`. The first argument, `false`, selects local recording, and the second, `0`, refers to the current user. The call returns an `SDKError` that the function goes on to inspect.